An engineer at an architecture firm, Dele, sends floor plans to Claude for review. His tool started with one 6000px-wide drawing per call. Now the architects want two revisions compared side by side, and he plans to attach both drawings at their full width.

The Claude API sets different dimension limits depending on how many images are sent. With one image, the height and the width can each be at most 8000px, so a lone 6000px drawing is within bounds. With multiple images, the maximum height and width drops to 2000px. Dele's comparison request holds two drawings, which puts it under the stricter rule. He needs to scale each plan down so that neither side exceeds 2000px before building the image blocks, or else keep sending one drawing per request. In both cases each image must also be no larger than 10MB after base64 encoding.